During a policy tidy-up, a developer at a music-streaming service finds a deny statement with an unusual name on the Amazon S3 bucket connected to Claude, and wonders whether it's safe to drop.

The statement is `NobodyHardDeletesSlabVersions`, part of the bucket policy for customer-owned storage with Enterprise Frontier Safeguards (EFS, beta) on Claude Platform. It denies `s3:DeleteObjectVersion` under `slab/` to every person and every role, and Anthropic's roles get no exemption.

Because of it, the bucket's lifecycle rules are the only thing that can permanently delete an object version under `slab/`. That guarantee has two conditions: versioning must be on, and the bucket policy must still contain the statement. Dropping the statement or switching versioning off ends the protection, so the developer should keep both. For a bucket that uses `safeguards-data/`, this also applies to `slab/` under that prefix.